**When a user's token count resets in Claude Desktop on 3P**

Token counts under the `inferenceMaxTokensPerWindow` cap do not reset at a fixed clock time. Each person's window opens at their first use of the app after the last window closed, runs for the configured number of hours, and then the count drops back to zero. A 24-hour window therefore follows the user's activity and need not match the calendar day. The length, between 1 and 720 hours, comes from `inferenceTokenWindowHours`, called "Token cap window" in the app and supported since version 1.2581.0.